cash-flow-snapshot, a skill in the Claude Small Business plugin, builds a 30/60/90-day cash forecast and flags the tight weeks. To produce it, the skill reads cash, invoices, bills and incoming settlements. Its default tools are Gusto, Intuit QuickBooks, MYOB, NetSuite, PayPal, Ramp, Shopify, Square, Stripe, Xero and Zoho Books. The plugin runs on Pro, Max, Ultra, Team and Enterprise plans, in Claude on the web or the desktop app.